A Safety Case closes once someone responds to it on Claude Platform on AWS, so permission to respond is also permission to close. Safety Cases are how an organization's team reviews messages flagged by automated safety monitoring. The response goes to `POST /v1/compliance/review/cases/{id}/respond`, and AWS IAM authorizes that request through `aws-external-anthropic:RespondToAccountComplianceReviewCase`, an account-wide action that cannot be narrowed to one workspace or region.